Kenji joins Claude usage data with the staff directory by email address. Half of the rows match, while the rest show short names like `ktanaka`.

In the Claude Desktop on third-party (3P) telemetry export, the value of `enduser.id`, the signed-in user's identity, depends on the sign-in:

* **Sign-in with identity claims**, for example Workforce Identity Federation or Google sign-in on Google Cloud's Agent Platform: the identity from the provider's claims, normally the email address.
* **No identity claims, device managed from the Enterprise Admin Console**: the email address of the user's Claude account.
* **No identity claims, other devices**: the operating-system login name.

Methods without claims include a static key, a credential helper, an application default credentials file, in-app AWS sign-in, and a named AWS profile. Kenji's unmatched rows fit the third case.